# Decision Guide: Which Common Room Skill Fits the Research?

The Common Room plugin for Claude offers several skills for learning about companies and people. The right one depends on what you already have. Three of them can reach Prospector, which covers companies and people not yet in Common Room.

**You have one company.** Use `account-research`. It can write a full overview, answer a targeted field question, respond honestly when data is sparse, or combine MCP data with LLM reasoning. Recent news comes from web search, and queries are scoped automatically to "My Segments," your territory. It also maps the buying committee, proposes candidates where there are gaps, and uses Prospector for companies missing from Common Room.

**You have one person.** Use `contact-research` with an email, or a name and company. Expect identity, CRM fields, scores, website visits, activity history, Spark analyses and conversation starters. Prospector lookups for people go by name and company.

**You have criteria, a model company or a list.** Use `prospect`. It keeps net-new companies (ProspectorCompany) apart from existing accounts (Organization), refines results over several rounds, and handles lookalike requests such as "find companies like [X]". A pasted list can be qualified against your ideal customer profile (ICP), with the fits saved to a segment.

**You have a meeting.** Use `call-prep` for a company snapshot, per-attendee profiles, signal highlights, talking points, likely objections and a recommended outcome, with Gong/call recording activity prioritized. Afterward it logs activities, an account note and role tags from the transcript or your notes.

**You have a week of meetings.** Use `weekly-prep-brief`, which covers each external call in the next 7 days with a snapshot, attendee profiles, signals and recommended objectives.